Mirela's team wrote a small in-house proxy that handles `POST /v1/messages` and nothing else. She wants Claude Desktop to use it, but the proxy has no endpoint that lists models.

That is supported. For Claude Desktop on third-party (3P), `GET /v1/models` is optional on an LLM gateway. Mirela sets the `inferenceModels` key, the administrator's explicit list of models, and gives every entry the full model ID that her proxy accepts. When all entries are full IDs, the app doesn't call `/v1/models` at all.

One setting overrides this: if `modelDiscoveryEnabled` is `true`, the app makes the `/v1/models` call anyway. Mirela checks that her configuration doesn't set it to `true`, and that no entry is a bare tier alias such as `sonnet`, which would also keep discovery on.